A pull request for a board-game rules explainer assigns a streamed Claude API response to a variable and leaves a comment: "remember to close this later." The reviewer sends it back. In the Anthropic Python SDK, `.with_streaming_response`, the property for streaming the HTTP response body yourself, has to be opened as a context manager. That requirement exists so that the response is reliably closed.

On the synchronous client, the corrected code uses `with`:

```python
from anthropic import Anthropic

client = Anthropic()

with client.messages.with_streaming_response.create(
    max_tokens=1024,
    messages=[{"role": "user", "content": "How does castling work?"}],
    model="claude-opus-5-6",
) as response:
    print(response.headers.get("request-id"))
    print(response.text())
```

Inside the block, `response.headers.get("request-id")` reads a header. If the explainer later moves to the `AsyncAnthropic` client, the opening keyword becomes `async with`, and the `.text()` call needs `await`.